An empty `text` block in a remote session transcript from the Claude Compliance API can stand for content that was withheld. The withholding covers some of the notes for the assistant that Claude's apps add to a user's message and do not show to the user; any other text that was added comes back complete. The "Retrieve remote session messages" endpoint flags each such emptied block with `added_as_context: true`.